Code reading a Claude Managed Agents (beta) event stream in Python can show the agent's words, report its tool calls, and detect when to stop. To stop, break out of the loop when `event.type` is `session.status_idle`, the signal that the agent is done. To report a tool call, read `event.name` (for instance `bash` or `write`) on events of type `agent.tool_use`. To show the words, go through `event.content` and print `block.text` for blocks whose `block.type` is `"text"`; those blocks arrive in `agent.message` events.